Lucía built a bookkeeping plugin that her accounting firm uses daily on Claude Enterprise. Clients at other companies have asked for it, and she has been emailing them zip files one at a time. She tried **Publish to org**, but that publishes to her own organization.

A public listing in the directory is what she needs. A plugin is submitted for that listing through the developer portal, and the **Directory** item in organization settings opens the portal for members with permission to submit. Lucía needs that permission first. In Team and Enterprise organizations, directory submissions are controlled separately from plugin availability, so the availability that her firm's Owner set for the plugin is a different matter from submitting it. She should also expect review: Anthropic checks plugins listed in the directory with automated validation and a security scan on every version.